Halfway through a refactor, Kenji types a long request into Claude Code in VS Code. No answer arrives, only a notice:

```text
The connection to Claude Code ended. Your message may not have been processed. Send it again.
```

He wants to know whether his request went through. The Claude Code VS Code extension can't tell him. It sent the message to the `claude` process, the underlying program that the extension launches, and the connection ended without an error before that process acknowledged or finished the message. Because the outcome is unknown, the extension asks for the message again, so Kenji resends it.

A teammate on an older release may remember other words for the same event. Before v2.1.336, the message read `The connection to Claude Code ended before this message completed — it may not have been processed, so please send it again.`